"Internal: it lists customer names and notification deadlines. Check who you share it with." That warning must follow the link whenever a run reports the URL of a particular internal dashboard. The same dashboard points to NCRs (nonconformance records) and 8Ds by reference alone and never includes what a redacted customer pack says. The page in question is the Quality Register, which belongs to Claude for Manufacturing, a plugin in Anthropic's claude-plugins-official GitHub repository.